Does earlier reasoning come along when a harder step gets passed up to a different model? On the Claude API, the answer depends on where the conversation started. Coming from Claude Opus 5.6 or Claude Sonnet 5.6, the thinking blocks that hold the reasoning are dropped. Coming from most other models, Claude Fable 5.1 being one example, they carry over. That describes a switch into Claude Fable 5.2 or Claude Mythos 5.2. Moving from one of these two models to the other retains the reasoning as well.